To learn why an observability platform isn't getting Claude API spans, you can read the most recent delivery error in the Claude Console. First generate traffic, either a Messages API request or a Managed Agents session, in a workspace the destination covers, and allow roughly a minute. Then open the OpenTelemetry settings page and find the destination's row. The **Delivery** column should read **Healthy**; when it reads **Failing** instead, hover over it for the last error.